**I'm new to mobile QA and would rather poke at a device by describing things like "tap the login button." Does the Kobiton plugin for Claude support that, and can it do lower-level stuff too?**

Both are covered by `run-interactive-session`, a skill in the Claude marketplace's Testing plugin for the Kobiton mobile testing platform. It performs interactive testing on Kobiton devices using natural language, turning what the user intends into CLI (command-line) commands.

Those commands include WebDriver actions, which cover finding elements, typing, clicking and swiping, so a request to tap a login button belongs to that group. They also include device operations, and `adb shell` is one that the skill's description names.